**Do I need to get into YC for an AI-built startup to work?**

No, according to Anthropic. Its guide "The Founder's Playbook: Building an AI-Native Startup" quotes Y Combinator (YC) partner Jared Friedman on how YC startups now build their codebases with AI-generated code, and it follows that quote immediately with the statement that "you don't need to join a YC cohort to succeed." The Playbook then describes a practice of founders in 2026 generally: they treat AI as core technical and organizational infrastructure. That phrase covers two sides of a company, the technical work of building the product and the organizational work of running the business.